**A subagent report that announces a model switch**

Sometimes a Claude Code subagent's report opens like this:

```text
⚠ This agent switched to <model> because its earlier model could not be used.
```

The line means the subagent completed its run on a different model from the one it used earlier. It met a failure, for example an unavailable model, and instead of stopping there it was switched by Claude Code to the first listed model willing to accept the request. The feature behind this is the fallback model chain. It has to be configured, and it acts only on the kinds of failure that the chain covers.